Priya's warehouse-audit agent on Claude Opus 4.5 makes a long chain of tool calls and reasons after each result. Her validator blocks any request whose reasoning allowance exceeds `max_tokens`, which leaves too little for the whole chain.

Her check is too strict for this case. The agent uses extended thinking (deprecated, thinking type `"enabled"`) with interleaving, where Claude thinks between tool calls through the `interleaved-thinking-2025-05-14` beta. With interleaving, `budget_tokens` covers every thinking block in one assistant turn, and for that reason it may be larger than `max_tokens`.

A ceiling still applies: the model's context window. A `budget_tokens` above it gets a 400 error from the Claude API. Priya's validator should compare the budget with the context window for interleaved requests, and keep the less-than-`max_tokens` rule for requests without interleaving.